**Q: Intermittent crash in my agent loop: it grabs the text from each Claude Opus 5.6 response, and sometimes there isn't any. The request itself succeeded. Is the API broken?**

No, that response can be valid. It happens when Claude Opus 5.6 delivers its answer through a tool, such as one that messages the user. After you return the tool result, the model's response to it might have no `text` block.

Fix the loop instead of treating the call as failed: confirm that a `text` block exists before you read it, and handle the case where none is present. Look first at the code path that runs right after you send back results from a tool that carries the model's answer.